**My HTTP library turns nested filters into brackets**

*I pass a nested object for the date range, and my library serializes it as `created_at[gte]`. The Claude Compliance API refuses it. Whose fault is that?*

The serializer is producing a name that the endpoint doesn't define. Range filters in the Compliance API use dot notation, so the bracketed form returns a 400 `invalid_request_error`:

```text
Unknown query parameter: 'created_at[gte]'. Did you mean 'created_at.gte'?
```

Write the key as a flat string with a dot:

```text
created_at.gte=2024-03-01T00:00:00Z
```

Don't strip brackets everywhere, though. The Safety Cases API is the exception, and its range filters do use them, as in `updated_at[gte]`. Array filters also keep a `[]` suffix, as in `activity_types[]`.